After updating, Kwame, a mobile developer, runs Claude Code's review command on his branch and wonders why it no longer suggests tidier code or faster loops. He also sees labels on the findings that he has not met before.

Both come from Claude Code 2.1.328. On most models, `/code-review` now limits itself to bugs and violations of CLAUDE.md. Cleanups for reuse, simplification and efficiency belong to a separate command, `/simplify`, which Kwame should run when he wants them.

On most models each finding is now tagged Important, Pre-existing or Nit, and every summary closes with a suggested fix. When the review turns up nothing, the list shows the words "Code review found no issues."